Adaptive thinking is the parent of interleaved thinking, the Claude Platform feature for thinking between tool calls. As a consequence, a model that uses it, such as Claude Opus 5.6, determines which tool results need more thought. The effect of interleaved thinking is on where thinking appears within a turn. The ability to chain tool calls does not depend on it, since chaining works whether or not the feature is active.